CoSens is a plugin listed in the Claude marketplace on claude.com. Its listing describes it as "CoSens Memory and RSI" and names three uses: recalling and saving durable context, uploading documents, and reusing Recipes learned from completed work. The plugin includes a connector to rsi.cosens.ai, four skills and five hooks.